**A "back after class" button**

Teachers using a curriculum planner on Claude Opus 5.5 often break off to teach a lesson. The developer's idea is a button that, when pressed, tells the app to hold the long conversation in storage for longer from that moment on.

Implemented as a mid-conversation move from the 5-minute prompt cache to the 1-hour duration, the button carries a price. In Anthropic's test, the first turn added at 1 hour to a conversation cached at 5 minutes wrote the whole prompt again, one time. At 100,000 tokens on Claude Opus 5.5 that turn cost $0.80 USD, whereas a turn that read the cache paid $0.02 USD of input.

On the Claude API, the duration is best chosen when the conversation starts. The developer can count the gaps between requests in past planning sessions and open new conversations with the duration that suits them.